A research software engineer is debugging a shared notebook and wants to look at what was recorded on a dataset object when it was registered for a model. The data preparation reference in the scvi-tools skill of Anthropic's Bio-Research plugin shows two entries to print. Both live in `adata.uns`, where `adata` is the AnnData object being prepared:

```python
# View registered data
print(adata.uns['_scvi_manager_uuid'])
print(adata.uns['_scvi_adata_minify_type'])
```

The keys are `_scvi_manager_uuid` and `_scvi_adata_minify_type`, each beginning with an underscore. Registration itself is the job of `setup_anndata()`, the function that registers data for the model, so these two print statements belong to checking the setup. For an scVI model, the same reference also gives `scvi.model.SCVI.view_anndata_setup(adata)` as a way to view it.